**Beginner question: what problem do Claude's "search result content blocks" solve? I keep seeing the term next to RAG.**

They solve source attribution for content that your own application retrieves. RAG (retrieval-augmented generation) apps look up relevant material and hand it to the model. When Anthropic introduced search result content blocks in beta on July 3, 2025, tools could return search results with proper source attribution, and Claude automatically cited those sources in its responses. The citation quality matched that of web search.

The practical effect was that custom knowledge base applications no longer needed document workarounds to get citations. A support bot that searches a product manual, for example, could return its hits as search results and have Claude cite them.